**`claude plugin validate` and `gatingHooks`**

`claude plugin validate` began reporting more about mods in Claude Code 2.1.290 (October 5, 2026). Each hook that a mod registers at a gating site was listed together with whether it has a `.catch`. When the command runs with the `--json` flag, the same information appears under the key `gatingHooks`.